**Q: My connection to the MCP server dropped mid-stream. Is there some special resume call, and should I retry instantly?**

There's no separate resume method. Under the MCP Events extension (SEP-3415, created 2026-10-05), when the connection drops on HTTP or the server stops sending on stdio, the client sends a new `events/stream` for the same subscription with its last known cursor, the opaque position from the latest notification:

```json
{"jsonrpc":"2.0","method":"events/stream","id":2,"params":{"name":"email.received","arguments":{"from":"*@anthropic.com","redact_pii":true},"cursor":"historyId_99842"}}
```

Hold off briefly first. Clients SHOULD wait a random jitter before reconnecting, so that a server restart does not bring every client back at the same moment. Replay is optional per event type, so some types give you only a `null` cursor.